Organization instructions, a feature of Claude Team and Enterprise plans, are meant to carry four kinds of guidance: communication standards, formatting requirements, compliance guidance, and domain-specific context. They suit behaviors that should be the same in every conversation, such as a required tone, a standard response format, or background that holds for the entire organization. Claude applies them in chat, Claude Cowork, and Claude Code.